**When a fixed header value stops being accepted by an MCP server**

Some remote MCP servers in Claude Code are set up with a static `Authorization` header written into their configuration. If the server refuses that value during a tool call, recovery has two parts: change the header where the server is configured, and then use `/mcp` to reconnect. Claude Code identifies this failure with the text `MCP server "<name>" rejected the Authorization header in its config (update it, then run /mcp to reconnect)`.